Mythos Preview has a minimum cacheable prefix of 2048 tokens, meaning that Claude prompt caching silently skips any shorter prefix on that model. The numbered models that share the Mythos name follow a different rule. Claude Mythos 5, Claude Mythos 5.1 and Claude Mythos 5.2 cache from 512 tokens, as do Claude Fable 5, Claude Fable 5.1 and Claude Fable 5.2. Before building on the 512-token figure, check it in the prompt caching docs.